A freelance bookkeeper has a calendar reminder that says "run inbox cleanup" every morning. The browser workflow itself is reliable by now, and the only manual step left is remembering to start it.

She can schedule the Claude in Chrome workflow through Claude Desktop. Claude in Chrome is the browser extension for paid plan users on Chrome. She opens Claude Desktop and sets up a scheduled task containing the workflow's prompt, plus a line asking Claude to use Claude in Chrome:

```
Go through my mail inbox: star anything mentioning deadlines, delete obvious spam. Tell me what needs my attention.
Use Claude in Chrome.
```

She then sets the task to require her computer. The task works only while the computer is awake, with both Claude Desktop and Chrome open, so she picks a time when her laptop is on and both are running.